**Your profiles map to people, but the link maps to an organization**

A design tool might hold separate user profiles for an art director, two illustrators and a copywriter at the same agency. The agency's Claude organization can be linked by just one profile, so the four can't each be linked to it. Anthropic's recommendation for Claude Platform's Linked billing beta is to add a fifth user profile that stands for the agency's organization and to link that one.